**Making a prompt edit take effect**

A prompt edit merged to `main` has no effect by itself in Anthropic's riv2025-long-horizon-coding-agent-demo repository, the archived Long-Horizon Coding Agent Demo from AWS re:Invent 2025. The change only counts once the Docker image has been rebuilt and pushed, and that holds for every prompt change. The onboarding guide traces this to how the image is assembled: the prompts are copied in by the Dockerfile instruction `COPY prompts/ ./prompts/`.